Noor's Model Context Protocol (MCP) client forwards servers' model requests to the Gemini API. The model asked for three lookups at once, the server returned them in the order they finished, and she has to match each answer to its call.

Proposal SEP-1577 (created 2025-09-30), which added tools to MCP sampling (`sampling/createMessage`), described this mismatch. It noted that the Gemini API uses a `function` role, similar to OpenAI's `tool` role, and has no tool call id concept. Gemini requires tool results in the exact same order as the tool use parts.

The proposal suggested a fix: an implementation could generate the ids itself and use them to reorder results. Noor assigns an `id` to each `tool_use` block, then sorts the returning `tool_result` blocks by `toolUseId` into the original call order. SEP-1577 is a historical record; the current specification is authoritative.